**Q: My understanding is that a "continue" slash command in Claude Code loads the saved state with an @ reference and works out the next step from the frontmatter. Is that right?**

Yes, that matches the template in the advanced-workflows reference of the plugin-dev plugin's command-development skill, published in Anthropic's claude-plugins-official repository. The continuing command declares `allowed-tools: Read, Write`. It pulls in the workflow state file using the `@` file reference syntax, then parses the YAML frontmatter at the top of that file to decide what comes next:

```markdown
---
description: Continue deployment workflow
allowed-tools: Read, Write
---

Reading workflow state from .claude/plugin-name-workflow.local.md...

Current stage: @.claude/plugin-name-workflow.local.md

[Parse YAML frontmatter to determine next step]

Next action based on state: [determined action]
```

The last line of the template is where the command states the action it chose from the stored state.